Why does a simple build take the agent so long? The developer of a school timetabling app set Claude up with the computer use tool, which operates a desktop through screenshots, mouse and keyboard. To run the build, Claude clicks a terminal window, types, and then waits for a picture of the result.

The delay comes from how the tool works. Computer use is the most general option on Claude Platform and the slowest one, because Claude typically needs a new screenshot after every batch of actions.

Running builds and tests is the bash tool's job, and editing files belongs to the text editor tool:

```json
{
  "tools": [
    { "type": "text_editor_20250728", "name": "str_replace_based_edit_tool" },
    { "type": "bash_20250124", "name": "bash" }
  ]
}
```

Narrower tools like these are preferred whenever they cover the use case. Computer use stays in reserve for tasks where nothing else fits.